A science department head worries that lesson plans drafted with Claude might copy a published curriculum's handouts word for word. Anthropic's `k12-lesson-plan-creation` skill forbids that for OpenSciEd, the curriculum it pulls science lessons from through the Learning Commons Knowledge Graph. From the materials of the chosen lesson, Claude is told to extract six things: the unit anchoring phenomenon, the unit driving question, the lesson's investigative phenomenon or question, the lesson's position in the unit storyline, which science and engineering practices (SEPs) and crosscutting concepts (CCCs) are foregrounded, and any specific routines or activity structures used. The skill states that OpenSciEd student-facing text, investigation prompts and discussion questions must not be reproduced verbatim. They must be rewritten as original content.